Questions about `cerebrium.toml`, about hardware and about autoscaling are the three areas where one Claude marketplace listing promises guidance that it describes as "verified". That word is the listing's own claim. The plugin it refers to is Cerebrium Skills, which offers the official Cerebrium agent skills for real-time AI workloads running on serverless GPU and CPU.